After submitting several Message Batches to the Claude API over a few days, a developer may want to walk through them from Ruby and see each one's ID. The Claude Ruby SDK handles this with two chained calls: one that lists the batches and one that iterates over the listing. Written out, the chain is `client.messages.batches.list.auto_paging_each`.

```ruby
client.messages.batches.list.auto_paging_each { |batch| puts batch.id }
```